**Q: When do Core Maintainers step into a decision in the MCP project, and when does it go all the way to Lead Maintainers?**

In the Model Context Protocol (MCP) project, Core Maintainers, who provide project-wide technical leadership, act in three cases: when a matter is escalated to them, when a question is cross-cutting, and when a process requires them. Specification changes and the approval of new Maintainers are examples of such processes.

Lead Maintainers, who hold the project's founding role, act more narrowly. They step in only on contested governance decisions or when the Core Maintainers cannot reach a decision. Day-to-day decisions reach neither group, because Maintainers, working group leads and interest group facilitators handle those within their scope.